**Q: Our sales team's numbers dropped 30% last quarter and I want Claude to help me figure out why. I'm worried it'll grab the first obvious explanation. How do I get a broader analysis?**

Provide process steps, meaning specific steps in your prompt for Claude to follow. Write them so that they cover multiple angles:

- Market conditions
- Individual performance
- Organizational changes
- Customer feedback

With those angles built into the steps, Claude considers each of them rather than jumping to the first obvious explanation for the drop. Process steps are worth considering whenever a task involves troubleshooting a hard problem, decision making or critical thinking, or when you want to force Claude to take a "wider" view, and a 30% sales decline fits that description.